**Q: Our routings list standard times in minutes, but the closed-job actuals are booked in hours. What happens when Claude for Manufacturing consolidates them?**

The `data-consolidate` skill records each time in its source unit, minutes or hours, with the unit named. It reads the unit from the header or a unit column, never from the size of the number.

In your case, where a routing states minutes and the actuals for the same operation state hours, the skill flags both rows and computes no conversion into the dataset. An undeclared unit gets the same treatment. There is one exception: the backflush check, which tests whether booked hours merely repeat the routing's standard, may convert for its own comparison, and it prints that it did.